**Q: We use `/anthropic/v1/messages` on Bedrock today. Does Claude Platform on AWS keep that `/anthropic` prefix in its paths?**

No. That path belongs to Amazon Bedrock's `bedrock-mantle` offering, which serves the Messages API at `/anthropic/v1/messages`. Claude Platform on AWS exposes the Claude API itself, with paths of the form `/v1/{endpoint}`.

| Offering | API surface |
| --- | --- |
| Claude Platform on AWS | Claude API (`/v1/{endpoint}`) |
| Amazon Bedrock `bedrock-mantle` | Messages API at `/anthropic/v1/messages` |
| Amazon Bedrock `bedrock-runtime` | Bedrock Converse / InvokeModel |

The host changes too when you move, from `bedrock-mantle.{region}.api.aws` to `aws-external-anthropic.{region}.api.aws`. Anthropic operates the latter, and some feature limitations apply to it relative to the first-party Claude API.